**Q: We're porting a .NET service to Go, and both versions have to talk to Claude in Microsoft Foundry for a while. What dependency does each need?**

For the C# service, add Anthropic's Foundry package:

```bash
dotnet add package Anthropic.Foundry
```

For the Go service, fetch the `foundry` package from Anthropic's Go SDK, keeping the `v2` segment in the path:

```bash
go get github.com/anthropics/anthropic-sdk-go/v2/foundry
```

If the Go version authenticates with Microsoft Entra ID, it needs the Azure Identity library too:

```bash
go get github.com/Azure/azure-sdk-for-go/sdk/azidentity
```

That last command is specific to Go and to Entra ID authentication. Both `Anthropic.Foundry` and the Go `foundry` package are the platform-specific way that Anthropic's client SDKs support Claude in Microsoft Foundry in those languages.